`ClaudeForFoundationModels` is released under the Apache 2.0 license. It is the beta Swift package, known as Claude for Foundation Models, through which Apple's Foundation Models framework can use Claude as a server-side language model. Its source code and a runnable example are on GitHub at https://github.com/anthropics/ClaudeForFoundationModels. An app adds it as a dependency in `Package.swift`:

```swift
dependencies: [
  .package(url: "https://github.com/anthropics/ClaudeForFoundationModels.git", from: "0.1.0")
]
```